A consultant who writes internal training on Claude Code has a slide explaining that the all-round helper Claude delegates to receives briefer standing instructions than the main conversation does. Before the next workshop, he checks whether the slide still holds.

It describes older behavior. The helper is the built-in `general-purpose` agent, and Claude Code 2.1.359, released January 5, 2027, changed it to use Claude Code's main system prompt instead of a separate, shorter one. The system prompt is the set of standing instructions an agent starts from.

He should rewrite the slide to say that, as of 2.1.359, `general-purpose` runs on the main system prompt, and that the separate, shorter prompt belonged to earlier versions. The change named this one built-in agent. Attendees can run `claude --version` to see which version they have installed.